Odd strings of letters and digits in some IAM role names bother a developer at a pet-adoption matching site, who would like to know where they come from. The Terraform setup for Enterprise Frontier Safeguards (EFS) on Claude Platform derives them. It first builds the roles' external ID as `anthropic-efs:<organization_id>`, or `anthropic-efs:<organization_id>:<user_profile_id>` when the bucket serves one customer. It then hashes that ID with the bucket name and keeps 20 characters, which makes the role names that bucket's own:

```hcl
role_digest = substr(sha256("${local.external_id}/${var.bucket_name}"), 0, 20)
```

That line must not be changed, and both IDs have to stay fixed. If either one changes, a later apply stops and says why. Forcing the change through replaces the roles, and once **Test setup** has passed in the Claude Console, Anthropic can then no longer reach the bucket.